**How to check an OSS review memo before it goes out**

The `/ip-legal:oss-review` skill, part of the ip-legal plugin in Anthropic's claude-for-legal repository on GitHub, produces a memo on open source license compliance. Before delivering it, Claude is directed to run through a quality checklist of eight items, grouped here by what they test.

*Check the inputs.*
1. The practice profile was loaded, along with any OSS policy. The profile lives at `~/.claude/plugins/config/claude-for-legal/ip-legal/CLAUDE.md` and is written by the plugin's cold-start interview.
2. The deployment model (SaaS, distributed binary, internal only, or embedded) was settled before any obligations were classified.

*Check the analysis.*
3. No dependency lacks a classification, and transitive dependencies are covered where available.
4. Any package with an unknown license is flagged. It has not been treated as permissive by default.
5. For every copyleft or non-OSI finding, the license text itself was read, not just the metadata. Non-OSI refers to source-available licenses such as SSPL or BUSL, which the skill says are not open source.

*Check the document.*
6. Citations carry source tags, such as `[SPDX]` or `[user provided]`, and no `verify` tag has been stripped. Tags like `[web search — verify]` mark citations with higher fabrication risk.
7. The approver is named, as the practice profile specifies.
8. The output is marked with the work-product header, which is taken from the plugin's configuration and differs by user role.